Priya is the only salesperson at a young software company, and she spends her mornings switching between Claude and several browser tabs. She wants to know whether Claude can connect to a sales database that shows which companies are hiring or have raised money, fills in contact details, and helps with follow-up emails.

The Claude marketplace lists a connector called Apollo.io for this kind of work. Its summary line reads: "Find leads by hiring and funding signals, enrich contacts, and manage outreach sequences." The listing describes Apollo as a B2B (business-to-business) sales intelligence and sales engagement platform connected to Claude. Those three jobs match Priya's mornings: finding leads, enriching contacts with missing details, and managing multi-step outreach. To connect it, she uses the "Add to Claude" button on the Apollo.io listing, which opens in a new tab.